**Q: Some of the commands Claude Code runs for me print huge amounts of output. I've heard that passing those jobs to a subagent keeps the clutter out of my main context. True?**

True, and it is one of two recommendations for keeping context lean in Anthropic's webinar "Maximizing Value from Claude Code." The first is to quiet noisy commands. The second is to hand high-output jobs to subagents, so that only the answer comes back from the job. In your case, a command that prints a lot can either be made quieter or be given to a subagent, which returns the answer to your Claude Code session without the bulk of the output.